A travel-itinerary builder sells to a tour operator that uses it in two ways. Employees draft trip plans with it, and the operator also embeds a Claude-powered planner on its website for travelers. Anthropic has approved the operator for zero data retention (ZDR), and the builder's router currently keys on client ID alone.

Client ID isn't enough here. When an approved end customer serves Claude to its own customers, only its internal use gets ZDR. With the operator's `data_retention_exemption` status at `active` on its user profile, the builder sends the employees' requests through the Claude API workspace with ZDR. The travelers' requests stay in the workspace with 30-day retention.

The router has to tell the two kinds of request apart itself, because a request sent through the wrong workspace returns no error.